An attached file in Claude Science opens as plain text in HIPAA organizations and in some Enterprise organizations, among them those that have the Compliance API turned on. Elsewhere, selecting an attached protein structure, molecule, sequence alignment, genome track or notebook in the chat, while on a computer, brings it up in an interactive viewer. On Team and Enterprise plans that viewer requires the **Artifacts** setting to be on.